**A roughly 70/20/10 split across devices**

About 10% of one founder's work happened on his phone, usually because an idea had come to him and he didn't want to wait. Around 20% was done on his laptop alone while he wasn't at home, and the largest share, about 70%, on his MacBook hooked up to an external monitor, keyboard and mouse. These estimates were given by Kostiantyn Vlasenko, the builder of the stress management app Respiro, in reply to "What does your workspace look like?" in Anthropic's Claude Code Day Zero Questionnaire dated May 1, 2026.